Visualizing how a codebase fits together, including its component relationships, data flow, layers and overall system architecture, while letting a person leave feedback through interactive comments, is the job of one particular playground template. Playgrounds are single-file HTML explorers that pair controls with a live preview and produce a prompt to copy back into Claude. The template written for this architecture use case is the code map template, `code-map.md`, shipped with the playground skill in the Playground plugin of Anthropic's claude-plugins-official repository on GitHub.